# How Claude Desktop handles a user who belongs to several organizations

The Enterprise Admin Console lets an organization manage Claude Desktop settings centrally, but a person's account may belong to more than one Claude organization. When one of those organizations uses the admin console and another does not, Claude Desktop opens in the organization that does not use it. The app then offers two choices: **Switch and restart** or **Not now**. Choosing **Not now** silences the question on that device, although the account menu still lets the user switch later.

Crossing the boundary always costs a restart. Claude Desktop restarts every time a user moves into or out of the admin console organization. A user leaves by picking **Log out** or a different organization in the account menu and then signing in to Claude again. Departure also ends the in-app sign-in to the organization's inference provider, the service that handles its model requests.

Administrators who do not want the prompt to be optional can turn on **Require this organization in Claude Desktop**, found under **Desktop sign-in** in **Organization settings > Desktop 3P > Connection**. This removes **Not now**. The prompt shows at the next app start or sign-in and cannot be dismissed. Browsers are unaffected.

A different organization's policy can also stand in the way. Another Claude Enterprise organization may block other accounts in Claude Desktop. If its block is on and yours is off, a user who has used Claude Desktop signed in to that organization cannot afterwards switch to yours on the same computer login. A device that already runs your configuration keeps it until its user signs out or switches away.